How a reported phase 2 effect becomes the true phase 3 effect is drawn as a series of bars, one for each adjustment the parameter sheet really applies, in the order the model applies them. The steps use model medians, which makes them add up to the true-effect median; a final step shows the observed effect given success. Splitting a parameter across bars is forbidden, as is a bar for a mechanism already priced inside another. Reference lines mark the design's detectable difference and the 80%-joint-win threshold. This report-opening chart is `effect_waterfall.png` in the Clinical Trial Forecast skill's `sim_finalize` prompt.